When the set of documents that an MCP server offers is looked up at run time, the server can build its list of resources (data addressed by URI) on the fly. In the example from Anthropic's mcp-builder skill, whose Node/TypeScript guide targets existing projects on SDK v1, a callback fetches the documents and maps each one to `uri`, `name`, `mimeType` and `description`, returning them as `{ resources: [...] }`. That async callback is handed to `server.registerResourceList()`.

```typescript
// inside the server.registerResourceList() callback
const documents = await getAvailableDocuments();
return {
  resources: documents.map(doc => ({
    uri: `file://documents/${doc.name}`,
    name: doc.name,
    mimeType: "text/plain",
    description: doc.description
  }))
};
```